On Google Cloud (Anthropic managed), the beta Archive Workspace endpoint is called through `claude.googleapis.com`. The URL contains the project, then `locations/global/claudeOrganization/invoke`, then the archive path. The POST has no body and uses an access token printed by gcloud as its bearer token.

```bash
curl https://claude.googleapis.com/v1/projects/$ANTHROPIC_GOOGLE_CLOUD_PROJECT/locations/global/claudeOrganization/invoke/v1/organizations/workspaces/$WORKSPACE_ID/archive \
    -X POST \
    -H 'Content-Length: 0' \
    -H 'anthropic-version: 2026-10-21' \
    -H "Authorization: Bearer $(gcloud auth application-default print-access-token)"
```